**Q: I run a small shop and just installed Anthropic's Small Business plugin. Does it have any guidance on writing ads, or will Claude produce the usual marketing fluff?**

It does. The plugin, kept in the anthropics/knowledge-work-plugins GitHub repository, includes an ad-manager skill with an ad copy reference, `reference/ad_copy.md`. That file covers two jobs: writing ads that sound like the business owner, and handing a visual off to Canva. Its first instruction to Claude is to read the shared voice profile before drafting anything. The reasoning is local: an ad carries the owner's name, and the owner's neighbors see it. The reference puts its position bluntly: "Generic ad-speak in a local market is worse than no ad."